**Capturing a clean string in a shell variable**

Quote characters inside a shell variable get in the way when the value is reused as an ID. The `ant` CLI can print a string from a Claude API response without the surrounding quotes, much as `jq -r` does:

```bash
NAME=$(ant beta:agents retrieve --agent-id agent_01... --transform name --raw-output)
```

`--transform name` picks the field from the beta agent resource. The global flag that drops the quotes is `--raw-output`, which can also be written `-r`.